**One codebase, deployed both on Amazon Bedrock and off it**

A team shipping the same Claude Managed Agents (beta) coordinator to two platforms can't rely on the newer delegation config for both. The Bedrock deployment accepts nothing but the older shape, and it has to do without an advisor model:

```json
{"type": "coordinator", "agents": ["agent_abc123"]}
```

Outside Bedrock, the newer shape is used, and requests carry the beta header `managed-agents-2026-04-01`, which the SDK adds by itself on `client.beta.agents.*` and `client.beta.sessions.*` calls. That newer shape is the `multiagent_20261001` type. Either block goes in the agent's `multiagent` field.